**Completing a PDF form with a live preview**

When a PDF contains form fields and the user wants to be guided through them one at a time while watching a live preview of the result, Anthropic's PDF Viewer plugin has a slash command for the job. The plugin lives in the anthropics/knowledge-work-plugins repository, and its command for interactive, field-by-field form completion is:

```
/pdf-viewer:fill-form
```